**How far back should a duplicate cleanup reach?**

Having noticed repeated passages in search output, the maintainer of a home-repair advice agent on the Claude API writes a cleanup function. The first draft walks the whole conversation and rewrites every search result it finds, including ones Claude received several turns ago.

The scope should be narrower. Deduplication targets the same passage printed more than once within a single search result, which happens when a tool returns one list per sub-query. In that result, each passage is printed once, tagged with its queries and with its citation label kept, never swapped for a pointer. Results from earlier turns are left untouched, so the cleanup belongs where each new result is assembled.

Before shipping anything, the maintainer should measure how much of the input the repeats represent. If they are a small share of input tokens, the change is not worth making.